Read-only access is not something the network settings of a Claude Managed Agents (beta) environment can express for an ordinary host. If the sandbox may install from a registry, it may also publish to it, and if it may clone from a code host, it may run `git push` there, using any credential that the command carries. Only Go's module services, `proxy.golang.org` among them, are narrower, taking a subset of `GET` and `HEAD` requests under `limited` networking. The general rule is that the environment grants access by host, not by operation.